**Isolating untrusted agent workloads on Google Cloud: how?**

*Self-hosted Claude Managed Agents, several workloads running untrusted code, all on Claude Models on Google Cloud (Anthropic managed). What's the right unit of separation?*

The Google Cloud project. Create a separate project for each untrusted workload. Multiple workspaces within one project won't do the job, because the IAM role that a self-hosted worker uses applies to all workspaces in its project. Three untrusted workloads, for example, call for three projects. Claude Managed Agents is in beta on this platform, and you write your own worker, which calls the Environments Work endpoints. Within each project, also run tool calls where the worker's cloud credentials and the cloud metadata server are unreachable.